**Q: A coworker told me our Primary Owner can export data from our Claude Team accounts. I don't remember anyone saying so. When are members told about this kind of thing?**

Members are told at setup. Details about data access and control are shared with you when your Claude for Work plan account is set up, and Claude for Work includes both Team and Enterprise plans. Your coworker is right on the substance: the Primary Owner, designated by your organization to manage Work accounts and their data, can request access to your user data through exports that may contain your conversations with Claude, uploaded files, and usage patterns. If you have further data privacy questions, contact your organization's account owner or owners.